# Design note: two limits on saved conversations in Claude for M365

Saved chats in the Claude for M365 Office add-ins face a count limit and a space limit, and the two work independently.

**The count limit** is fixed. The `claude-chat-history` and `claude-chat-history-second` stores each retain the 50 most recent conversations for a given user, organization, and Office app, and the add-in automatically deletes anything older. Because the count is per app, heavy use in Excel does not consume Word's 50.

**The space limit** is the browser profile's storage quota, and the response to running out depends on the platform:

- In most environments, the oldest conversations are deleted to make room.
- In Office on macOS and in Safari, no conversations are deleted for this reason. A conversation too large for the remaining space simply stops being saved, and messages that follow its last save are not kept.

The consequence differs for users. On most platforms a full profile costs old history, while on macOS and in Safari it costs the unsaved messages of the conversation that no longer fits.

**One extra source of space on macOS.** In Excel, PowerPoint, and Word on macOS, the add-in can delete the entire `claude-office-snipped-results` store when quota runs out, to make room for conversations, and it records the time of its last attempt in local storage. Content that earlier add-in versions left in this store is also deleted when the user starts a new chat, deletes all chats, or opens a saved conversation. Removing it does not damage history, since every saved conversation carries its own copy of that content.